A core facility manager looks after several cell counters. When a result looks odd, he wants the spreadsheet itself to show which machine produced it.

The `flatten_asm` Python function does this for ASM, a hierarchical JSON format for instrument data. It appears in the flattening guide of the instrument-data-to-allotrope skill, which belongs to the bio-research plugin in the `anthropics/knowledge-work-plugins` repository. The function reads `device-system-document` from the technique's aggregate document (`agg_doc`) and renames two fields:

```python
device = agg_doc.get("device-system-document", {})
device_info = {
    "instrument_serial_number": device.get("device-identifier"),
    "instrument_model": device.get("model-number")
}
```

So `device-identifier` fills the `instrument_serial_number` column and `model-number` fills `instrument_model`. In the guide's cell counting example, those values are `VCB001` and `Vi-CELL BLU`. Because metadata is repeated per row, the manager sees both columns beside every measurement.